A missing observation layer, sitting upstream of every prompt, is what limits most Claude-powered products, according to one argument put forward for Code with Claude. On this view the bottleneck lies before the prompt is written, and it is not the model or the harness around it. The claim covers most such products rather than all of them, and it appears in the session description for Tsukumo Labs, a company that builds Claude-powered agents from opt-in desktop traces.